**What to look for in the receiver's logs**

Marco runs the observability backend for a mobile games studio. A colleague is about to check that Anthropic can deliver to it, and Marco wants to know what will arrive so that he can search for it, and whether it will carry the usual headers.

The check is the Claude API's Test a Telemetry Destination endpoint, `POST /v1/organizations/telemetry_destinations/{destination_id}/test`. It sends exactly one span, named `anthropic.test`, and it uses the headers registered on the destination. Marco can search for that span name.

The span is sent once, without retries. If Marco's backend does not accept that single attempt, the same call makes no second try. The response reports `result.type` as `failure`, with the reason in `error`. To try again, the colleague makes a new test request, waiting 10 seconds between tests of the same destination.